**Could someone sketch the paging loop for a scheduled read of Security posture activities from the Compliance API?**

Each run calls `GET /v1/compliance/activities` with a 4-hour look-back and walks the pages:

```text
query = activity_types[]=org_security_control_attestation_updated
      & created_at.gte={now - 4 hours}
      & order=asc
      & limit=5000
cursor = null
loop:
  if cursor is null:
    page = GET /v1/compliance/activities?{query}
  else:
    page = GET /v1/compliance/activities?{query}&after_id={cursor}
  for activity in page.data:
    if activity.id is not in stored_ids:
      store(activity)
      add activity.id to stored_ids
  if not page.has_more: break
  cursor = page.last_id
```

The first request has no cursor. For every page, store only the activities whose `id` you haven't stored yet. Stop when `has_more` is false. Otherwise send `page.last_id` as `after_id`, which with `order=asc` returns the next page of newer activities. The cursor starts at null again on every run, so it is never carried over from the previous one.